An application deployed across several clouds needs to know which model is listed for a `budget_tokens` reasoning budget in all of them. Claude Mythos Preview drops out because only the Claude API lists it. Claude Opus 4.5, Claude Opus 4.6 and Claude Sonnet 4.6 drop out on Azure-hosted Microsoft Foundry and on the Amazon Bedrock offering other than bedrock-runtime. What remains for extended thinking on the Messages API is Claude Haiku 4.5, marked available on the Claude API, Amazon Bedrock, Claude Platform on AWS, Google Cloud and Microsoft Foundry.